# Settings that must agree with each other in the Claude Messages API

Some request values are legal or illegal only in relation to a second value. Reading one field in isolation does not reveal the problem. Three such pairs come up in raw HTTP requests.

**Pair 1: `budget_tokens` and `max_tokens`.** Models that predate adaptive thinking (that is, models older than Claude Opus 4.6, Claude Sonnet 4.6 and Claude Fable / Mythos 5/5.1/5.2) take extended thinking in this shape:

```json
"thinking": {"type": "enabled", "budget_tokens": 2048}
```

The budget must be at least 1024 and strictly less than `max_tokens`. The value 2048 is fine next to a `max_tokens` of 16000 and wrong next to a `max_tokens` of 2048. Anyone who lowers `max_tokens` should recheck the budget.

**Pair 2: disabled thinking and effort, on Claude Opus 5.** Sending `"thinking": {"type": "disabled"}` turns thinking off on this model, provided that `output_config.effort` is `high` or below. Raising effort to `xhigh` or `max` while thinking is disabled produces a 400. This pair is specific to Opus 5: on Claude Opus 5.5, Claude Opus 5.6 and Claude Sonnet 5.6, no effort level makes `disabled` valid.

**Pair 3: the `fallbacks` field and the `anthropic-beta` header.** Refusal fallbacks, a beta feature, let the API retry a request that `claude-fable-5-2` declined on another model. The field has two forms, and each has its own header requirement:

| Form | Accepted header values |
| --- | --- |
| Array, such as `[{"model": "claude-opus-4-8"}]` | `server-side-fallback-2026-06-01`, `server-side-fallback-2026-07-01` |
| Scalar, `"default"` | `server-side-fallback-2026-07-01` |

Code that moves from the array to the scalar while keeping the `-2026-06-01` header no longer meets the requirement. A `server-side-fallback-*` value other than these two returns a 400.